**Malformed revocation requests in Claude Platform OAuth**

Most refused revocation calls in the Claude Platform OAuth beta come back as HTTP 400, with `error` and `error_description` in JSON. A revocation must identify exactly one target, so sending both `token` and `connection_id` is refused, and so is sending no `token`, `connection_id`, or `user_profile_id` at all. A badly formed ID or a credential placed in the query string gets refused the same way. The `error` value for these mistakes is `invalid_request`.